**Anthropic-managed storage during a pending attach**

Anthropic-managed storage is where Sealed Safety Data might go while a bucket attach is still taking effect, if the workspace had no safety data bucket before. This applies to customer-owned storage under Enterprise Frontier Safeguards (EFS), which is in beta. Anthropic's servers don't all pick up the change at once. For that reason, send only test requests with no sensitive data until 10 minutes after the first new object arrives in your bucket.